An eval can expose a poor latency change once it runs, but it has no way to reveal that a skipped change would have helped a Claude API workload. For that reason a cached table of platform availability is not enough evidence to drop a lever from a measured latency search. The lever's own up-to-date documentation page has to confirm it before the plan marks that lever "not available".